Suppose an agent on the Claude API needs a new tool at turn ten, or should lose access to one. Rewriting the top-level tool list forces a full prompt cache rebuild, because tools render first, ahead of system and messages. The way around this is to leave that list alone and state the change inside the conversation with a `tool_addition` or `tool_removal` block. Send the beta header `inline-tools-2026-09-15` or `mid-conversation-tool-changes-2026-07-01`, and use a model that supports the blocks, for example Claude Sonnet 5.5.